Higher customer satisfaction and a lower volume of in-house support work are two outcomes reported in one Anthropic customer story. The satisfaction gain was credited to Claude following complex instructions and policies exactly. The drop in the company's own support volume was said to leave more time and resources for business growth. Both results belong to Decagon, the customer support software platform that Anthropic profiled for its Claude-powered agents.